**Q: I assumed the proxy settings in Claude Desktop didn't cover the app's Git operations. One of our Git hosts can't go through the proxy. What now?**

That assumption is out of date. Claude Desktop v20.24353.0, released on 2027-01-05, changed the app's own Git traffic over HTTPS to use the proxy named by `egressProxyUrl` or `egressProxyPacUrl` (the setting that points to a proxy script). Sessions also began using that proxy when the script answers slowly.

For hosts the proxy can't carry, list them in `NO_PROXY` in Claude Code's managed settings. Be careful if `NO_PROXY` would be your first managed setting, because adding it can turn off other policies. In that case, follow the procedure called "Add a key to Claude Code managed settings".